**Why can't I just find-and-replace the old figure in my pitch deck? What does deck-refresh look for that Ctrl+H wouldn't?**

One number often appears in several written forms, and a literal find-replace matches only one of them. Anthropic's deck-refresh skill, in the pitch-agent plugin, describes four kinds of variant, using an illustrative $485M. Scale can differ (`$485M`, `$0.485B`, `$485,000,000`), and so can precision (`$485.0M`, `~$485M`) and unit style (`$485MM`, `$485 million`, `485M`). The value can also be embedded in a sentence or an axis label. In the skill's example, `$485M` on slide 3, `485` on slide 8's chart axis and `$485.0 million` in a slide 15 footnote are three instances of the same number, and find-replace misses two.